A developer whose programming language has no official Anthropic SDK can still call the Claude API. So can someone who wants to issue HTTP requests directly instead of going through a client library. The approach for either need is raw HTTP: the request is composed by hand and sent to an endpoint such as `https://api.anthropic.com/v1/messages`, and cURL is the tool used to illustrate such requests.